Up to 16 key-value pairs of one's own choosing can be recorded on an Amazon Bedrock memory store that is managed with the Anthropic Terraform provider. Each key can be as long as 64 characters and each value as long as 512 characters, and the values are strings. These pairs are optional and go in the `metadata` map of the `anthropic_beta_bedrock_memory_store` resource.